After reading a TypeScript example, a Ruby developer building a flashcard generator wrote `rescue Anthropic::RateLimitError` to slow down when the Claude API returns a 429. The name looks plausible, but it points to the wrong place.

In the Claude API Ruby SDK, exception classes live in a dedicated errors namespace, `Anthropic::Errors::*`. The correct clause includes that middle segment:

```ruby
rescue Anthropic::Errors::RateLimitError
  # 429: back off and retry
```

The PHP SDK also keeps its exceptions in a dedicated namespace, `Anthropic\Core\Exceptions\*`. A PHP version of the flashcard tool would refer to `Anthropic\Core\Exceptions\RateLimitException`. Other statuses follow the same pattern: a 404 is `Anthropic::Errors::NotFoundError` in Ruby and `Anthropic\Core\Exceptions\NotFoundException` in PHP.